**Session-specific guidance for a memory store, up to 4,096 characters**

Suppose one Claude Managed Agents session should check its memory store before beginning any task. A memory store (beta) holds text documents across sessions and has its own `name` and `description`, both set on the store. Guidance meant for a single session goes on the attachment, can run to 4,096 characters at most, and is displayed to the agent together with those two values. The place for it is the optional `instructions` field of the `memory_store` entry in the session's `resources` array.